**A session went quiet overnight and nobody noticed until morning. What monitoring would have caught it?**

A webhook alert on idle sessions. For Claude Managed Agents (beta), the recommended alerts cover three moments: a session goes idle, a session reaches its budget, and a session terminates. When the idle alert arrives, check why the session went idle.

You can add a second, optional layer: an offline review job that you run yourself on a schedule. It reads the events of each session that went idle or terminated, so every such transcript gets reviewed. Store the events you want to keep in your own logs.